**Q: How does a `k12-lesson-differentiation` plan justify which students land in which group, and are those groups permanent?**

Check P8, flexible grouping, addresses both in Anthropic's skill. The teacher plan's `Flexible Grouping` section must state the evidence or basis used to assign students to each tier. Acceptable examples include a specific prior exit ticket, a diagnostic score, or the line "Default profile applied — no diagnostic data available". Leaving the section blank or writing something generic fails the check.

The groups are not meant to be fixed. The same section has to say explicitly that tier assignments are revisable based on formative evidence from this lesson, and that they are not a standing ability track.